# Design Note: The Reasoning Behind MCP's Governance Choices

This note covers two design decisions in SEP-932, the Specification Enhancement Proposal (SEP) created on 2025-07-08 that gave the Model Context Protocol (MCP) project formal governance. The model took inspiration from Python, PyTorch and Rust, cited as successful open source projects. SEP-932 is a Final, historical record and leaves out anything changed afterward.

**Context.** The proposal described MCP's informal decision-making as lacking in four areas: visibility into how decisions were made, defined ways for contributors to shape direction, a structure for resolving disputes, and the ability to scale. Without formal governance it foresaw a fragmenting ecosystem, technical decisions that were unclear or inconsistent, declining trust and participation from the community, and contributions that could not be managed effectively at scale.

**Decision: membership belongs to people.** SEP-932 explicitly tied membership to individuals instead of companies. It gave three reasons:

- Decisions should put the integrity of the protocol ahead of corporate interests.
- No single organization should be able to capture the project.
- Continuity should hold when a person moves to a different employer.

**Decision: protocol changes go through SEPs.** The proposal credited the SEP process with four guarantees. Every protocol change undergoes thorough review. Input from the community is collected systematically. Design decisions are written down for posterity. Implementation comes before finalization, which means a change is built before its proposal is finalized.